# Decision guide: which Claude Code runner pool key does this activity describe?

A self-hosted runner pool for Claude Code can have two kinds of key minted for it. The Compliance API activity feed (`GET /v1/compliance/activities`) records each kind under a separate activity type, so choose the type by what the key does.

| | Registration key | Agent proxy key |
|---|---|---|
| Activity type | `claude_code_runner_pool_secret_minted` | `claude_code_runner_pool_proxy_key_minted` |
| Used by | Runners | A customer-run agent proxy |
| Purpose | Presented to join the pool | Traded for short-lived proxy tokens |
| Can register runners | Yes | No |
| Key value recorded | Never | Never |
| Required key fields | `jti`, `runner_pool_id` | `jti`, `runner_pool_id` |
| Optional key fields | `expires_at`, `label` | `expires_at` |

**To find keys that let runners join a pool,** look at `claude_code_runner_pool_secret_minted`. Its `label` is the label the key was minted with. One registration key is minted automatically when a pool is created, and it carries the label "Initial key".

**To find keys for an agent proxy,** look at `claude_code_runner_pool_proxy_key_minted`, which records that an administrator minted one. Such a key cannot register runners.

**To revoke an agent proxy key later,** keep the `jti` from its mint activity. This is the key's unique identifier, taken from its JWT `jti` claim, and it can be used for revocation. The `runner_pool_id` (for example "ccpool_01HX...") names the pool the key was minted for, and `expires_at` is a date-time giving when it expires.

**To recover a key's value,** the feed is the wrong place. Neither activity contains the key itself.